**Q: We save Claude Fable 5.2 conversations from production and want to replay them under another team's account. Will the earlier reasoning come along?**

Only if that account is linked to the one that produced the conversation. The API drops Claude Fable 5.2 `thinking` blocks, the content blocks that carry the model's earlier reasoning, when another account produced them. A replay through an unrelated account therefore runs without those blocks, even if your stored copy is unchanged.

To keep them, send each stored conversation through the account that originally produced it, or through an account linked to that one. If your archive mixes conversations from several accounts, route each replay according to its own origin.